To verify that a particular Claude Managed Agents session runs its turns on US inference, look at the session object rather than the workspace's `default_inference_geo`. When the session is created it captures a copy of the agent's configuration, model settings included, and the pin is visible in that copy independent of the current default. With the Python SDK (0.121.0 or later, beta header `managed-agents-2026-04-01`), a `session` returned by `client.beta.sessions.create` exposes it here:

```python
print(session.agent.model.inference_geo)
```